**Can I open a pull request against anthropics/launch-your-agent? I assumed it's an actively maintained project.**

No, that assumption is mistaken. The README of anthropics/launch-your-agent, the repository holding the Claude Code skill for building on Claude Managed Agents, describes it this way: "Reference implementation. Not maintained and not accepting contributions." A pull request therefore doesn't fit the repository's stated policy, and you shouldn't count on ongoing upkeep. The code is licensed under Apache 2.0. For the API itself, the README treats the Claude Managed Agents documentation as the authority.